**Q: I want to back up each layer of our Claude Tag instructions separately: org, workspace, channel. What should I read?**

Read stored values once per level. In the Claude Tag API (beta, for Claude Enterprise organizations only), a `GET` with `include_inherited` left at `false` returns just that channel's or workspace's own `instructions`. The text in your organization's Slack defaults is the exception, and you find it in claude.ai.

An inherited read won't serve for this. It joins every level's text, and the instruction entry in `sources` is a list of contributing levels, broadest first, that shows whose text comes first but not where each part ends. That list is empty when no level contributes text. In a stored-values read, it can name only the channel or workspace itself.